**Claude Platform and Claude Enterprise compared: how far a CMEK commitment reaches**

Both Claude Platform and Claude Enterprise support customer-managed encryption keys (CMEK), where the key lives in the customer's key management service (KMS) and Claude keeps a pointer to it. The products differ in what the key is bound to, and therefore in what options remain later.

| Question | Claude Platform | Claude Enterprise |
| --- | --- | --- |
| What receives the key? | A workspace | The organization |
| Can the key be removed or replaced? | No | No |
| Is there a route to another key, or to none? | Yes: create a new workspace with a different key or no key, then move traffic to it | No, not within the organization |

On either product the step is one-way. A workspace or organization that has a key can't switch to another one and can't return to having none. Coverage looks forward on both as well: the key protects data written after it takes effect.

Claude Platform adds a side effect. Attaching a key locks the workspace's data retention setting, so that setting should be final before anyone attaches.

The products share one behavior when Anthropic can't reach the key, for instance during a KMS outage. Requests that store data under the key might still succeed for up to 1 hour, and after that they fail until Anthropic can reach the key again. On Claude Enterprise those requests include messages in chat and in voice mode, so people talking to Claude are affected by the outage.